**Yesterday I pasted a long error log into a prompt and Claude Code shrank it to one of those little placeholders. Can I find that prompt again by searching for words from the log?**

Yes, on Claude Code 2.1.314 or later. Press Ctrl+R to search your prompt history and type text from the log. The October 30, 2026 release improved prompt history so that Ctrl+R matches text inside collapsed `[Pasted text]` pills, which are the placeholders you saw. The pasted content is searchable even though the prompt shows it collapsed.